# Exporting Claude conversations: confirm storage, then enable

Before prompts and responses flow into your OpenTelemetry spans, look at the receiving platform. Its access and retention settings will govern that text, so confirm that they satisfy your organization's requirements. Then enable capture wherever you need it, remembering that each Claude API destination and each Anthropic SDK client is set separately. The option is called Full content when you add a destination and `content` in SDK configuration. Destinations ignore it and send only metadata if your organization has a HIPAA or FERPA data-handling restriction with Anthropic.